A developer building a Zoom Team Chat bot needs to know which webhook events to expect from the Zoom Chatbot API. Five common types cover messages and commands, button clicks, form submissions, installation and removal. In that order they are `bot_notification`, `interactive_message_actions`, `chat_message.submit`, `bot_installed` and `app_deauthorized`. This list comes from `webhook-events.md`, a reference file in the Team Chat skill of the partner-built Zoom plugin for Claude, published in Anthropic's knowledge-work-plugins repository on GitHub.